The `request_host` value on a `request completed` line holds the hostname of the connector that a request was for. When you read the log of `mcp-proxy`, the proxy of a Claude Enterprise MCP tunnel, use it to pick out the test call. For a connector whose URL is `https://docs.abc123.tunnel.anthropic.com/mcp`, find the line showing `docs.abc123.tunnel.anthropic.com` in `request_host`, then read `status` on that same line to see how the MCP server responded.